**Circleback: origins of a meeting intelligence company**

Circleback is a meeting intelligence platform built on Claude, and it is the subject of one of Anthropic's Claude Platform customer case studies. The product takes what people say in meetings and converts it into structured, actionable insights, with the aim of saving teams hours and removing information silos, meaning pockets of knowledge that one group holds and others cannot reach.

The company was founded by Kevin Jacyna and Ali Haghani. Before starting it, both had watched important information go poorly captured at work. Jacyna described the pattern from his own career: "As a software engineer, I'd call someone who understood a problem, get the context I needed, but then lose critical details after we hung up. Meanwhile, critical information was constantly disappearing into Slack threads across the organization."

Underneath that experience was a structural problem. Teams wrote their meeting documents separately and in isolation, so the documents never linked up. Connecting related work, or picking up where an earlier conversation had ended, was close to impossible. When AI models emerged, Jacyna and Haghani saw a chance to gather those scattered conversations into structured organizational knowledge that teams could act on.

The founders' ambitions extend past notes for single meetings. Circleback's long-term vision is organizational intelligence, with the product serving as an organization's default source of truth. Haghani gave the reasoning: "What people say in conversations represents the most current reality of what's happening in an organization—it's more up-to-date than anything written in documentation."